TTLT (time to last token) is wider than its name suggests: it is not limited to the tokens of a single Claude response. The `/claude-api latency-optimize` workflow defines it as the time until the full task is finished, with every model call and every tool run included. A slow tool therefore lengthens TTLT just as a slow model call does.